**Q: Brand new to this. I've installed the Commercial Counsel plugin from claude-for-legal. What should I run first?**

Follow the three-step quick start in the plugin's README. First, get interviewed, so the plugin learns how your team works. Second, review a contract by passing a file name to the review command. Third, check what is coming up for renewal. In order, the commands are:

```
/commercial-legal:cold-start-interview
/commercial-legal:review vendor-msa.pdf
/commercial-legal:renewal-tracker
```

Here `vendor-msa.pdf` is the README's example file; substitute your own contract. The interview comes first because it writes the practice profile, a plain-English document about your team that every other skill in the plugin reads before doing anything.